Message Batches on Claude Platform do not offer server-side fallback. When a safety classifier declines a request in a batch (many Messages API requests processed asynchronously), the platform does not hand that request to a different model. The result simply comes back with the stop reason `refusal`. Recovery is the developer's job: read the batch's results, gather the refused requests, and submit them to another model, for instance as a second batch.